Plugin-dev's skill-development skill, part of Anthropic's toolkit for building Claude Code plugins, asks that skill instructions use objective, instructional language. The focus belongs on what to do rather than on who should do it. It marks this line as correct:

```
Parse the frontmatter using sed.
```

Three phrasings are marked incorrect, and each one names an actor:

```
You can parse the frontmatter...
Claude should extract fields...
The user might validate values...
```